**Self-test: risk detection on self-hosted Claude Managed Agents**

Risk detection checks agent sessions on a self-hosted server, sends email about new high-risk ones, and can pause agents automatically. Answer each question, and then compare.

**Questions**

1. A developer who isn't an administrator finds that risk detection paused her agent overnight. What can she do?
2. An administrator paused a different agent by hand. Is the answer any different?
3. Someone opens an agent's page in the console and finds no **Resume**. What should they suspect?
4. The server log contains `must be one plain email address`, and the configured value is `Ops Team <ops@example.com>`. What should it be?
5. After two people edit the settings file, the log contains `a key is written twice`. What is the repair?
6. The log contains `the server answered 535`. Which values need attention?

**Answers**

1. She asks an administrator, because no other user can resume an agent that risk detection paused.
2. No. The same rule covers an agent that an administrator paused.
3. Risk detection might be off on the server. Causes to check include a custom authorization service, a setup for several tenants, and `risk_detection.serve` set to `false`.
4. The value should be `ops@example.com`. The server expects the form `local@domain` without a display name.
5. The settings file holds two sections with the same name. Merge them into a single section.
6. Correct `mail.username` or the mail password, which the `CMA_MAIL__PASSWORD` environment variable holds.

For questions 4 to 6, the fix ends with a restart of the server.